An operations analyst at a utility company is asked two questions: which ways in are attached to one particular routing design, and which exist overall. She also has to attach one and detach another.

The Zoom Contact Center API calls these flow entry points. According to the Zoom plugin's inventory in Anthropic's knowledge-work-plugins repository, one path scoped to a flow handles listing, adding and removing, while a separate path takes no flow ID at all:

```
GET    /contact_center/flows/{flowId}/entry_points   ListFlowEntryPoints
POST   /contact_center/flows/{flowId}/entry_points   AddFlowEntryPoints
DELETE /contact_center/flows/{flowId}/entry_points   RemoveFlowEntryPoints
GET    /contact_center/flows_entry_points            ListentryPoints
```

For her first question she uses the GET with `{flowId}`. For the second she calls `flows_entry_points`, written with an underscore and no ID. The base URL is `https://api.zoom.us/v2`.